Dozens of reference files can sit in one directory while Claude opens exactly one of them. If the work at hand calls for the sales schema alone, the schema is read into context and the remaining files are left where they are, at a cost of zero tokens. What gets read depends on what each task needs. On Claude Platform this behavior of Agent Skills, the filesystem-based packages that give Claude domain expertise, is called on-demand file access.